Claude Models on Google Cloud (Anthropic managed) is the Claude API run by Anthropic and reached through a Google Cloud project. When Claude Code uses this provider, several features are unavailable: Fast mode in the Code tab of Claude Desktop, Remote Control, cloud sessions, MCP connectors from claude.ai, Channels, the `/design-sync` and `/import` commands, and server-managed settings. The list is not complete. Other features that are unavailable or only partially supported appear on the **Google Cloud (Anthropic managed)** tab of the Claude Code feature availability summary.